An address on a hosting service's shared domain won't carry a Sign in with Claude app (beta) through publishing. The OAuth app needs a domain that belongs to you, and unless your organization proved that domain earlier, you also need access to change its DNS records. These requirements attach to the app's homepage setting, which has to be filled in before you publish. The Claude Console offers two places to enter it: the **Prove your domain** step and the **Appearance** tab.